Sample apps in seven flavors ship with a fraud-ring analysis toolkit on Claude Platform on AWS. The developer advocate maintaining them guessed one method name by changing capitalization, and the Go sample broke.

The method creates a Verification Portal enrollment link, the URL an end customer opens to connect their user profile to their Anthropic organization. On Claude Platform on AWS it is in the beta namespace and corresponds to `POST /v1/user_profiles/{id}/enrollment_url`. The names are:

- Go: `client.Beta.UserProfiles.NewEnrollmentURL()`
- C#: `client.Beta.UserProfiles.CreateEnrollmentUrl()`
- TypeScript: `client.beta.userProfiles.createEnrollmentURL()`
- Java: `client.beta().userProfiles().createEnrollmentUrl()`
- PHP: `$client->beta->userProfiles->createEnrollmentURL()`
- Rust: `client.beta().user_profiles().create_enrollment_url()`
- CLI: `ant beta:user-profiles create-enrollment-url`

Go is the odd one, starting with `New`. TypeScript, PHP and Go write `URL` in capitals, while C# and Java write `Url`.